**Authentication for Update Federation Issuer**

The Claude API's beta Update Federation Issuer endpoint (`POST /v1/organizations/federation_issuers/{federation_issuer_id}`), which edits a registered external OIDC identity provider, requires an OAuth access token carrying the `org:admin` scope. There are two ways to obtain such a token: a workload identity federation rule, or this login command.

```bash
ant auth login --scope org:admin
```

Admin API keys are not accepted by this endpoint. The token is sent in the `Authorization: Bearer` header of the request.